The `email_verified` claim, which marks a verified address when signing in with Claude (beta), appears only in ID tokens from a sign-in, so an app has to remember it across refreshes. Each time the person signs in, save two things: the email address, and whether the ID token included `email_verified`. When a refresh later returns an address, compare it with the saved one. A match keeps the status that it had at sign-in. A new address counts as unverified.